Two colleagues, a maintenance lead and a quality engineer, want to split the job of collecting records before their plant's setup conversation. Each asks which files fall to them.

The intake list in the `onboarding` skill of the Claude for Manufacturing plugin divides neatly. Its production and maintenance group asks for an MES (manufacturing execution system) or production export covering jobs, work orders, cycle times and downtime; a maintenance history or work-order dump from the CMMS, the maintenance management system; an asset or equipment register of machines, work centers and cells; and a historian or sensor export, if the plant has one.

The quality group asks for a recent NCR (nonconformance report), a recent 8D or corrective action report, inspection records or FAI (first article inspection) reports, and either the quality manual or an ISO / AS9100 / IATF certificate.